**Identify, grant, verify, refresh: cloud accounts in Anthropic's Verification Portal**

An admin connects an AWS account, a Google Cloud project, or a Microsoft Azure subscription to an organization by linking it in the Verification Portal. The work has a fixed order. First, the admin identifies the account. Next comes granting verification access in the cloud, and the last step is having the portal verify that access. Until verification succeeds, the attempt lives only in the admin's browser, and other admins see the account as not linked.

Once linked, an account can be refreshed with the **Refresh** control. A refresh can end without linking a Claude Platform organization. No single fix covers that outcome: the admin reads the message that **Refresh** displays and acts on that text.

Timing explains one such message. When the portal reports “No Claude Platform organization was found for this account” and the organization is newly created, the right response is to let a few minutes go by and click **Refresh** on the same linked account a second time. The condition matters, because this advice is for organizations that were created recently.

Exact wording also matters when the admin asks for help. A request about an account that won't verify or link should reproduce the message word for word and state two identifiers: the name of the organization and the ID of the account. The Anthropic account team and Anthropic support both accept such a request.